The team behind a recipe-suggestion app finds that a Claude setting changed overnight. The developer searches the Google Cloud project's logs and sees that a colleague opened the Claude Console the evening before, but nothing about what was edited afterward.

That gap is expected with Claude Models on Google Cloud (Anthropic managed). Cloud Audit Logs covers only requests that pass through the `claude.googleapis.com` service. Opening the Claude Console leaves an entry in the Admin Activity logs, the always-on log type, yet actions taken once a person is inside the Console can go unrecorded there.

The tool for this job is the Compliance API. Turning it on and reading its Activity Feed gives the team a record of changes made in the Claude Console, which complements the Cloud Audit Logs entry showing that the Console was opened.